**Q: In Anthropic's research agent walkthrough, the point of Skills is that the agent doesn't have to work out a method from scratch, right?**

Right. Anthropic's guide to building effective AI agents says Skills let the agent in its illustrative single-agent research example apply proven frameworks rather than reasoning from first principles, which the guide says improves both accuracy and efficiency. Skills are modular packages of specialized knowledge and workflows that an agent draws on when needed. The hypothetical research agent uses three kinds, among others it may have: research methodology skills, which guide systematic literature review approaches; data correlation skills, which supply frameworks for identifying meaningful patterns; and business intelligence skills, which keep insights aligned with organizational priorities.